**Claude Mythos 5.2: capabilities and access**

Claude Mythos 5.2 is a model that offers the same capabilities as Claude Fable 5.2. Access to it is limited: only organizations verified through Anthropic's Cyber Verification Program or Life Sciences Verification Program can use it. The first program addresses organizations doing legitimate security work, and the second addresses life sciences work on the Claude API. An organization without verification through one of these programs isn't offered Claude Mythos 5.2.